Revising a slide-based check for understanding should touch only two things, the slide that is affected and the matching place in the teacher guide, with everything else left as it was. Delivery is kept equally simple: the teacher receives the links in plain words, with no talk of tools or formats. Claude gets both instructions from the "Hand it over" part of `rendering/claude-artifact.md` in Anthropic's `k12-check-for-understanding` skill.